**Matching your voice and focusing your review**

If a Claude Cowork research memo should sound like your own work, with the same voice, citation style and structure, give Claude something to follow: a memo you admire, placed in the working folder that Claude reads from. If you want to know which passages deserve attention first during review, have Claude mark its doubts by including the words "flag anything you're not confident about" in the prompt.